RFC 6749, the OAuth 2.0 specification, governs three parts of Claude Platform OAuth: the authorization code flow, the token endpoint at `https://auth.claude.com/v1/oauth/token`, and error responses. Claude Platform OAuth is a Beta Service, so its endpoints, parameters, and behavior can change, and it might not be suitable for production use. Among the errors that `auth.claude.com` returns on your redirect URI, `user_profile_already_linked` is the one that isn't a standard OAuth 2.0 error.